**Does a Claude Platform on AWS org ever get upgraded on its own, or must I ask every time? And is the monthly spend cap a separate thing from throughput?**

Upgrades can happen without a request. An organization on Claude Platform on AWS can move to a higher usage tier automatically as it accumulates a record of paid AWS Marketplace invoices.

Throughput and the cap are linked. Usage tiers are fixed steps, and each step bundles a set of rate limits with a monthly spend cap. When your organization moves up a tier, both rise together. If you'd rather not wait for invoice history to build up, you can also request a higher tier from Anthropic.